**Q: A colleague says "doing nothing" counts as a competitor in Anthropic's competitive-brief framework. Is she right?**

She is. The competitive-brief skill in the product-management plugin places it under indirect competitors, which it defines as products that solve the same problem but differently. Its example of a different approach to the same user need is spreadsheets versus a dedicated project management tool. The skill says to include "non-consumption" in this category, explaining that sometimes the competitor is doing nothing or using a manual process. Indirect competitors are one of four levels in the skill's competitive set, with direct competitors, adjacent competitors and substitute solutions making up the rest.